**Q: If I send a transfer message over the Zoom Video SDK command channel slightly before the customer finishes joining, they'll still get it once they're in, right?**

No. According to the Video SDK web troubleshooting guide in the partner-built Zoom plugin for Claude, the command channel does not replay history. In a custom waiting room flow, where a message on that channel tells the customer to move from the waiting session to the main session, a customer who wasn't fully in the waiting session when the message was sent misses it. The visible result is that Admit gets clicked and no transfer happens. The guide's fix is to hold transfer state on the backend and let the customer fetch the transfer details after join.